**Worked Example: From a Claude Conversation to a Client Deck with Gamma**

Consider a team that has to present to a client and whose organization already has an Anthropic commitment. This example follows that team using what the Claude Marketplace listing says about Gamma, a visual communication platform powered by Claude.

**Step 1: Obtain Gamma.** The product is sold through the Claude Marketplace. Because this organization has an existing Anthropic commitment, it can apply that commitment to the purchase. The option depends on already having such a commitment.

**Step 2: Begin in conversation.** Gamma has a native connection to Claude. The team discusses the client's subject in Claude, and the listing says that connection allows a move from conversation to a client-ready deck in one motion.

**Step 3: Give Gamma its input.** There are two forms the input can take. The team can describe the topic of the presentation, or it can connect its source material.

**Step 4: Let Gamma build the deck.** Structure, layout, imagery and copy are the four elements that Gamma handles. The listing presents this handoff as the way to "dramatically reduce presentation prep."

In this sequence the team supplies the subject and the material, and Gamma produces the organization, visual arrangement, images and text of the presentation.